`privacySettings` is the example object that the co-browsing guide in the partner-built Zoom plugin (anthropics/knowledge-work-plugins) labels as GDPR/CCPA compliant data handling for Zoom Cobrowse. It combines three measures: `piiMask` hides fields with the `.pii-mask` class from the agent, `sessionRecording: false` means sessions are not recorded, and `dataRetention: "24h"` auto-deletes session logs.

```javascript
// GDPR/CCPA compliant data handling
const privacySettings = {
  piiMask: {
    maskType: "custom_input",
    maskCssSelectors: ".pii-mask"
  },
  sessionRecording: false,  // Don't record sessions
  dataRetention: "24h"      // Auto-delete session logs
};
```